**I picked a model with `[1m]` in its name in Claude Code and now I get an error about usage credits. I don't want to pay extra. How do I make it go away?**

The `[1m]` suffix marks the variant with the 1M-token extended context window. The error `Usage credits required for 1M context` appears because your plan includes that window only through usage credits. Since you explicitly selected a `[1m]` model, run `/model` and choose a model without the `[1m]` suffix. That clears the error and puts you on standard context.

Should the error persist after the `/model` change, a 1M model ID may be set in another of the configuration locations where Claude Code reads the model. Check those locations in priority order.